**Recovering a channel's identifier after refused Claude Tag settings**

An error from a Claude Tag setup request does not always mean the Slack channel was left untouched. If the Claude beta API sets the channel up but then refuses the `settings` sent with it, the caller gets the refusal while the channel remains set up with none of its settings set. Its identifier is in the error at `details.slack_channel_id`. This follows from setup and settings being separate steps, with `settings` applied just as an update would apply it. The endpoint is Set Up Slack Channel, `POST /v1/organizations/claude_tag/slack_channels`.